**Which cloud sessions go away with a chat**

In the unified Claude experience, a chat can have sessions in the cloud started for it, and those sessions can start further sessions. When a Claude Enterprise organization removes the chat through the Compliance API, the first group is deleted and the second group is left in place. The endpoint with this one-level effect on cloud sessions is Delete chat.